**Review: A Data Team's Onboarding Note for Open Targets in Claude Code**

A bioinformatician drafted a setup note for colleagues who want the Open Targets integration, which gives Claude access to the Open Targets Platform's drug target and disease data. The draft read:

```
/plugin install open-targets@life-sciences
```

> Then ask Claude to update Open Targets records with our results. Everything here is Apache 2.0.

**Comment 1: Steps are missing.** The marketplace is added before the plugin is installed. The full sequence in Claude Code is:

```
/plugin marketplace add anthropics/life-sciences
/plugin install open-targets@life-sciences
```

After those two commands, restart Claude Code and run `/mcp` to verify that the server is connected.

**Comment 2: The connector does not write.** It exposes the Open Targets Platform GraphQL API as read-only, so updating Platform records through it is not possible. Reading is broad, since the connector includes all sources listed in the Open Targets Platform documentation.

**Comment 3: State the team's use cases.** Bioinformaticians, data engineers, machine learning engineers and R&D IT teams are among the intended users. Their uses include combining Open Targets data with proprietary datasets, building internal data platforms and solutions, and training models on biological data. The note should describe bringing Open Targets data alongside the team's results, not sending results into the Platform.

**Comment 4: Two sets of terms apply.** Apache 2.0 is the license of the connector code. The Platform data is marked CC0 1.0, which places it in the public domain and allows downstream consumption without restriction. Academic and commercial use are both permitted.